A developer building a Claude-powered chemistry tutor saves only a case number and a pass/fail mark for each test question. Reviewing a bad score means hunting through another file to find what was asked.

The results format used by `/claude-api build-eval` keeps that context in the row. Its `results.jsonl` file holds one JSON object per case, with these fields:

- `prompt_id`, which identifies the case, and `prompt`, its full text.
- `tags`, an ordered list of labels.
- `stop_reason` and `status`, where `status` is `ok` or `truncated`.
- `grade`, the case's score.
- The side-channel metrics the developer chose to track, such as `latency_s`.
- `model`, taken from the response and not from config.

The runner writes each row as its case completes, so a crash partway through the chemistry set keeps the questions already finished.